Looking up one fact with Claude's web search tool usually costs 1–3 searches, whereas comparing several companies or products can run to 10 or beyond. A developer who wants an enforced ceiling per turn in the Messages API should choose the number with those ranges in mind, and remember that failed searches are counted too. The ceiling is set with `max_uses` on the tool definition:

```json
{"type": "web_search_20250305", "name": "web_search", "max_uses": 10}
```